Saying "Send" after a board meeting at Airtree posts a roughly 250-word summary to a Slack channel. That summary is one of two key outputs; the other is a detailed meeting record, which works like an analyst agent by adding what was learned to the board prep and saving it in the relevant Google Drive folder. Covered and outstanding items are identified by comparing the meeting notes with the prep documents. The venture firm calls this workflow its Board Summary Skill, built for Claude Cowork.